**Q: Where in the conversation does the compaction block have to go? Claude Messages API.**

It goes first, and it stays out of `system` messages. The Claude Messages API returns HTTP 400 with `error_code: "compaction_block_misplaced"` in two cases: when the `compaction` block is not the first block of the conversation, or when it is in a `system` message. Either condition alone produces the error. A text block placed ahead of the `compaction` block, for instance, means the `compaction` block is no longer first. The accompanying `details` is a `CompactionBlockMisplacedErrorDetails` object with the same `error_code`.